Before a two-week integration rewrite, a developer at an event-ticketing company considers disabling the Claude Platform interface that reports his organization's activity. He plans to re-enable it afterward and catch up on whatever he missed.

That interface is the Compliance API, and the catch-up works for only one kind of record. Access Transparency events, the `anthropic_access` entries written when someone at Anthropic views the organization's data, keep being recorded by Anthropic while the Compliance API is off. He can't read them during that time, because reading requires the API to be on, but they become readable once it is turned back on.

The rest of the organization's activity is different: it isn't recorded while the Compliance API is off, and it can't be recovered later. If he wants an unbroken history of that other activity, he should leave the Compliance API on throughout the rewrite.